Every wedding-speech drafting request that event agencies run through one small app lands on the app maker's own Claude API bill, and the maker passes the cost along by hand. The agencies have Claude organizations and would rather pay Anthropic themselves.

Linked billing, part of Claude Platform OAuth (a Beta Service), is built for this. The maker sends each agency to approve the product's OAuth app, and the agency does so once. That approval creates a connection between the agency's Claude organization and one of the maker's user profiles, a record in the maker's own organization that stands for that customer. The maker saves the connection. From then on, the app's back end can bill Claude API requests to the agency's organization without sending the agency through approval for each request.